**Confirming `promptCacheTtl` on a Claude apps gateway**

`promptCacheTtl` is the managed policy key that requests a one-hour prompt cache TTL for the main Claude Code conversation. To confirm that it works, sign in to the Claude apps gateway as a user the policy matches, then check which TTL the cache writes used. Repeat the check for each model the gateway serves by passing `--model`.